# Which models have fast mode or per-message effort on Claude Models on Google Cloud (Anthropic managed)?

Two controls vary by model on this Anthropic-operated platform. Fast mode is requested with `speed: "fast"`. Per-message `effort` is a beta that is set through a system message's `output_config`.

| Model | Fast mode here | Per-message `effort` here |
|---|---|---|
| Claude Opus 5.5 | Yes, in Messages and Managed Agents | beta |
| Claude Fable 5.2 | Yes, in Messages API requests | beta |
| Claude Mythos 5.2 | Yes, in Messages API requests | beta |
| Claude Opus 5 | No | beta |
| Claude Opus 5.6 | unconfirmed | beta |
| Claude Sonnet 5.6 | unconfirmed | beta |
| Claude Sonnet 5.5 | unconfirmed | beta |
| Claude Haiku 5.5 | unconfirmed | beta |
| Claude Fable 5.1 | unconfirmed | beta |
| Claude Mythos 5.1 | unconfirmed | beta |
| Claude Opus 4.6 | No, `speed: "fast"` returns a 400 | not listed |

**If the workload runs in Managed Agents and needs fast mode,** pick Claude Opus 5.5. No other model has fast mode in Managed Agents on this platform.

**If it sends Messages API requests,** Claude Opus 5.5, Claude Fable 5.2 and Claude Mythos 5.2 all qualify. For Claude Opus 5.5, add this field to a plain Messages request and omit the `fast-mode-2026-02-01` beta flag:

```json
{ "speed": "fast" }
```

**If it must stay on Claude Opus 5,** fast mode exists only on the Claude API, in both Messages and Managed Agents. Per-message `effort` is still available to it here in beta.

**If the cell says unconfirmed,** support has not been verified either way, so test before depending on it.